Partway through a coding session in the Claude desktop app, a question can come up that would pull the main conversation off course if you asked it there. The Code tab provides a way to put that question to Claude and leave the main thread undisturbed. Claude Code Desktop calls it a side chat, and you open one when such a question arises.